A pet-grooming chain's booking assistant keeps getting asked about overnight boarding, which the chain doesn't provide. The developer has written a rule to refuse, but he wants the refusal to sound friendly and keep the conversation going.

In a Claude support prompt, a sample interaction can demonstrate a guardrail, meaning a do or don't for handling customers. Anthropic's Acme Insurance guide opens its examples with exactly this case:

```
<example 1>
H: Hi, do you offer commercial insurance for small businesses?

A: Ah! Unfortunately, we don't offer commercial insurance at this time.
However, we do provide a range of personal insurance products including car insurance and electric car insurance.
Would you like to know more about these offerings?
</example 1>
```

The reply politely says no, names what is available, and asks whether the customer wants more detail. Since samples guide Claude's responses, the developer can write a matching exchange that declines boarding, mentions baths and trims, and offers details.